The `extra_body` option and bracket access form a round trip for undocumented properties in the Anthropic Ruby SDK. `extra_body`, set under `request_options:`, sends an undocumented body parameter to any endpoint, and brackets on the response read an undocumented property. Since `extra_` values override documented parameters of the same name, pass only trusted data.

```ruby
anthropic = Anthropic::Client.new
value = "example"
message = anthropic.messages.create(
  max_tokens: 1024,
  messages: [{role: "user", content: "Hello, Claude"}],
  model: :"claude-opus-5-6",
  request_options: {extra_body: {my_body_parameter: value}}
)
puts(message[:my_undocumented_property])
```